An IT helpdesk bot escalates hard tickets mid-chat by moving to `claude-opus-5-6` and adding a diagnostics tool. Sending either change on the ongoing conversation returns a 400 error.

The bot uses message threads, a beta Claude API feature that stores a conversation on the server. Within a thread, `system` and `tools` are create-only, and fields such as `model` are fixed. Changing any of them means starting a new thread with the full conversation and the new values. In Python, using the application's own variables for the prompt, tools and history:

```python
escalated = client.beta.messages.create(
    model="claude-opus-5-6",
    max_tokens=1024,
    system=system_prompt,
    tools=new_tools,
    messages=full_conversation,
    thread={"type": "create"},
    betas=["message-threads-2026-08-12"],
)
```

Later turns continue from `escalated.id`. On a model with preserved thinking, changing `system` or `tools` also requires leaving earlier `thinking` and `redacted_thinking` blocks out of the history.